How far an organization's HIPAA configuration reaches is spread over three Booleans in the Compliance API's effective organization settings. Having the configuration at all is shown by the always-included `hipaa_compliance_enabled` (admin setting "HIPAA configuration"). Coverage of Claude Code and Cowork in local mode is shown by `hipaa_claude_code_cowork_restrictions_enabled`. Coverage of unified Claude, Claude Code cloud sessions and other cloud features is shown by `hipaa_full_configuration_enabled` (admin setting "Unified HIPAA configuration"). The last two are reported for Claude Enterprise organizations, and the last one stays false while Claude Code is under zero data retention.